A Sentry OAuth grant stored in a Managed Agents vault can stop refreshing, for instance when the grant is revoked or the Sentry session behind it lapses. In the Sentry autofix quickstart, fixes that used to work then end in `mcp_authentication_failed_error`. So that a person learns of the problem before the next issue's session runs into it, the quickstart's CLAUDE.md in anthropics/claude-quickstarts proposes an optional step: register a webhook for the event `vault_credential.refresh_failed`.